**`user_preferences`: status, eligibility and scope**

`GET /v1/compliance/organizations/{org_uuid}/user_preferences`, a beta endpoint of the Claude Compliance API, returns the instructions that one organization's current members saved for Claude. Only Claude Enterprise organizations can use it. Although the path sits under an organization, the required scope is `read:compliance_user_data`, not `read:compliance_org_data`, and a Compliance Access Key missing the user-data scope receives 403 Forbidden.

```bash
curl --fail-with-body -sS \
  "https://api.anthropic.com/v1/compliance/organizations/91012d09-e48b-438e-a489-1bebfd8fa6f9/user_preferences" \
  -H "x-api-key: $ANTHROPIC_COMPLIANCE_ACCESS_KEY" \
  -H "anthropic-version: 2026-10-21"
```